Oluwaseun's plugin is supposed to be recommended when Claude Code reads a project's `package.json`. His first attempt never fired. His second worked for him but failed for teammates on Windows.

Both problems come from the `file` regular expression in `manifestDeps`, a signal under `relevance.signals` that inspects package manifests Claude has read. His first version, `^package\\.json`, was anchored at the start, but the path Claude Code tests is typically absolute, so the anchor belongs at the end. His second version, `/package\\.json$`, required a forward slash. Claude Code doesn't normalize separators for this signal, so Windows paths arrive with backslashes.

This `file` value in `marketplace.json` accepts either separator and anchors at the end:

```json
"file": "[/\\\\]package\\.json$"
```

The `cwd` and `filesRead` signals differ here, because both are forward-slash normalized.